`financial_skill/SKILL.md` is an accepted position, and so is a bare `SKILL.md` at the upload root, but a copy buried two folders deep meets neither option. Size is the second check: files adding up to 30 MB or more when uncompressed are over the limit, however small the archive is. These are the two structural requirements for uploading a custom Agent Skill to a Claude Platform workspace, namely `SKILL.md` at the root or atop one enclosing folder, and a total below 30 MB.